A dashboard tile at a climbing-gym route-description service is labeled "Anthropic staff access, last 24 hours." The developer who built it assumes that the log behind it starts instantly and updates live.

The log is Access Transparency, the Compliance API record of access to an organization's data by Anthropic personnel, and it has two separate delays. After Access Transparency turns on, recording starts within 2 hours. After an access is recorded, its event arrives in the Activity Feed within 2 business days of that access.

A 24-hour window can therefore look empty while an event is still on its way. The developer relabels the tile to say that the latest 2 business days may be incomplete. The record includes only what Access Transparency covers, and on Claude Platform it has no record for data in customer-owned storage (the organization's own bucket).